Two labels replace a growth percentage when the year-ago figure cannot support one. "n.m." appears for year-over-year EPS (earnings per share) growth when the base quarter's EPS is negative; otherwise EPS growth is calculated just like revenue growth. "y/y not available" appears for a business segment when no row with the same segment name exists for the year-ago quarter. Claude follows these conventions in the calculation phase of `earnings-preview-single`, a skill that S&P Global's partner-built plugin supplies in Anthropic's financial-services repository.